**Design note: what redaction does to a memory version**

Claude Managed Agents keeps the history of a memory store (persistent memory that outlasts a session) as memory versions. A version is an immutable `memver_...` snapshot written for each mutation, and the set of them supports audit and rollback. When the text held in a snapshot has to be removed, the API offers one operation for it, RedactMemoryVersion:

```
POST /v1/memory_stores/{memory_store_id}/memory_versions/{version_id}/redact
```

Redaction blanks four fields and leaves the rest of the audit trail usable.

| Cleared | Preserved |
| --- | --- |
| `content` | actor |
| `content_sha256` | timestamps |
| `content_size_bytes` | |
| `path` | |

After the call, a reviewer can still tell who made the change and when, but can no longer see the text, its hash, its size or the path of the memory. Tooling that displays history should therefore not assume that every version has a `path`.

Redaction targets a single `version_id`, so a tool built on it first has to locate the versions concerned. `GET /v1/memory_stores/{memory_store_id}/memory_versions` helps with that through its filters. `memory_id` restricts results to one document, `session_id` or `api_key_id` to one origin, `operation` to one kind of change, and `created_at_gte` with `created_at_lte` to a time window.

Memory store endpoints are in beta and take the `anthropic-beta` value `agent-memory-2026-07-22`. Redaction continues to work on a store that has been archived.